Pulling one day of an organization's artifact-creation numbers from a terminal takes a URL, a bearer token with `read:analytics` scope and a UTC date. A version header, shown here as `2026-10-21`, may be included but can be left off.

```bash
curl -G https://api.anthropic.com/v1/organizations/analytics/artifacts \
    -H 'anthropic-version: 2026-10-21' \
    -H "Authorization: Bearer $ANTHROPIC_API_KEY" \
    -d 'date=2026-09-01'
```

This curl command calls the Claude API's beta Get Artifact Activity endpoint, `GET /v1/organizations/analytics/artifacts`.